**Downloading an Artifact version that has several files**

Some Artifact versions cannot be delivered as one file, for example because they contain more than one. Anthropic's Compliance API can package such a version as a ZIP archive that includes an index, `files.json`. The caller asks for this by adding `multi_file_format=zip` to a Download Code Artifact Version Content request (`GET /v1/compliance/apps/code/artifacts/{artifact_id}/versions/{version_id}`). Versions of Claude Docs and Claude Sheets are excluded and are never returned as ZIP archives. For those, a version with more than one file gets a `422` with `multi_file_unavailable` whether or not the parameter is set.